Skill and plugin security scanning, which checks added skills and plugins for signs of misuse, is on by default for Claude Enterprise organizations that hadn't chosen a setting before October 2, 2026. It doesn't apply to organizations that use customer-managed encryption keys (CMEK), zero data retention (ZDR), or HIPAA configurations.